Denying a connector request in Claude can be done with or without blocking the connector, and the admin chooses which. Approving the request is the other possible answer. Admins on Enterprise plans can take these actions in beta, unless theirs is a HIPAA organization, through the connector endpoints of the Admin API that Anthropic announced on December 9, 2026.